A chief operating officer at a mid-sized logistics firm has been asked by her board to bring an AI tool into daily work across the company. She wants something practical to read first: what people use such a tool for, how long a rollout takes, and what others learned by doing it.

Anthropic publishes a guide on claude.com for this purpose, titled "Deploying Claude across your organization: How Anthropic uses Cowork". It describes itself as a practical guide for deploying Claude Cowork across a business. It suits her request because it contains the three things she is looking for: use cases, timelines, and lessons from Anthropic and other organizations. The guide is listed as a 35-minute read, so she can set aside that time before drafting her plan for the board.